Picture a staging workspace that has been writing Sealed Safety Data to your Amazon S3 bucket, and a production workspace you have just pointed at the same bucket. Fresh objects keep landing under `slab/` or `safeguards-data/slab/`, yet they are no evidence that production's switch is in effect. The way forward is to ask your Anthropic account team before production carries real traffic. This exception applies to any customer-owned storage bucket in Enterprise Frontier Safeguards (beta) that another workspace already sends data to.